**An original resource left unmanaged after changing Claude organizations**

A resource that Terraform used to manage can end up outside it when the Anthropic Terraform provider is switched to another organization. The trigger is applying a plan that creates the resource again: once that apply runs, Terraform no longer manages the first one. A clean-looking run therefore doesn't show that the switch was safe. The provider does have a stop for organization switches, but it is only a possible outcome. When it fires, the error reads `Resource belongs to another organization`.